Three helper functions have piled up in a furniture marketplace's Rust backend, all for notifications about its listing-writing agent. One tries to confirm who sent the request, another looks at when it was sent, and the last turns the payload into a struct. The maintainer would like to delete them.

For Claude Managed Agents webhooks, the HTTP deliveries that carry such notifications, the Rust SDK has one beta call that covers all three jobs:

```rust
let event = client.beta().webhooks().verify(&body, &headers)?;
```

`verify` makes two checks, one on the delivery's signature and one on its timestamp. When both pass, the return value is the parsed event, so the handler needs no decoding step of its own. `body` has to be the raw request body, and `Client::from_env()` picks up the secret from `ANTHROPIC_WEBHOOK_SIGNING_KEY`.